**My Go cleanup job for Claude Tag sends the delete request straight away. Should it do anything to the channel beforehand?**

Yes, in most cases it should turn Claude off first. The Claude Tag API (beta, Claude Enterprise organizations only) protects channels in use by usually refusing a removal while Claude is on. Have the job find the channel's `slch_` ID and set its `Enabled` setting to `false`. Go and C# spell it `Enabled`; elsewhere the name is `enabled`.

One exception changes the sequence. Under a restricted compliance configuration, such as zero data retention, you can't change that setting. There the job only needs to find the ID, and removal works even while Claude is on. Either way, the removal can't be undone.